**Removing built-in search and fetch from Claude's Office add-ins**

Queries from the built-in web search and web fetch tools in Claude for Excel, PowerPoint, Word, and Outlook go to Anthropic's search provider. An admin can take both tools away, together with the user-facing toggle for web search, while code execution keeps working as before. One entry in the Claude for M365 `disabled_features` configuration key does all of this: the slug `web_search`.